`-1` is the value that asks for the server maximum, about 1 MiB for each string, on `tool_use_input_max_bytes` and `tool_result_max_bytes`. These parameters of the Compliance API's remote session messages endpoint (Claude Enterprise only) cap tool block size and default to 10,000 bytes each. Setting either to `0` returns 400 Bad Request. A truncated `tool_use` input isn't valid JSON, so parse only untruncated inputs or refetch with a higher cap.

```bash
curl --fail-with-body -sS -G \
  "https://api.anthropic.com/v1/compliance/apps/sessions/remote/cse_01WpQrStUvXyZaBcDeFgHjK6/messages" \
  -H "x-api-key: $ANTHROPIC_COMPLIANCE_ACCESS_KEY" \
  -H "anthropic-version: 2026-10-21" \
  --data-urlencode "tool_use_input_max_bytes=-1" \
  --data-urlencode "tool_result_max_bytes=-1"
```